Midway through a long refactor in VS Code, a freelance developer named Oluwaseun had two questions. He wanted to know how much of his plan he had used, and he wanted to try a different approach from an earlier point without losing the conversation he already had.

Two January 2026 releases of Claude Code addressed these in VS Code. Version 2.1.14 (January 20, 2026) added a command that displayed current plan usage:

```text
/usage
```

Version 2.1.19 (January 23, 2026) enabled session forking and rewind for all users in VS Code. Forking branches a session so that a second line of work can proceed, and rewind goes back to an earlier point. Because both were enabled for all users, Oluwaseun had them once he was on 2.1.19.